The outreach-composer skill in Anthropic's Small Business plugin has Claude offer the owner a choice when some contacts have a phone number and no email address. Claude says how many contacts are affected, says it is not drafting email for them, and presents two options. One is a call script: "same opener, same reason for reaching out, built to say". The other is to send those contacts back to lead-finder to look for an address first. Claude then asks the owner which one they want.